**Checking that an incoming webhook is genuine**

Dmitri's PHP endpoint receives webhook events from Anthropic. He wants production traffic checked for a valid signature, but his unit tests feed in hand-written payloads that have none, and he has been commenting code in and out to cope.

The beta webhooks helpers in the Anthropic PHP SDK separate these jobs. Version 0.45.0 (2026-08-31) changed `unwrap` so that it verifies webhook signatures, and it added `parse_unverified` for parsing without that check.

The production endpoint should use `unwrap`, while the unsigned test payloads go through `parse_unverified`. Anyone upgrading across 0.45.0 should review existing `unwrap` calls, because signature verification is new behavior there. Real incoming requests get no signature check from `parse_unverified`.

Separately, 0.45.0 added support for organization compliance settings in the Admin API.